How does a coordinator in the Claude Managed Agents beta keep its declared workers yet lose the freedom to invent new ones? On the `multiagent_20261001` type, shutting off all of `subagents` goes too far, because `subagents: {"type": "disabled"}` takes the roster down too. The narrower change is `{"type": "disabled"}` on `subagents.inline_agents`. If dynamic workflows are enabled, a second step follows: disable `inline_agents` under `workflows` in the same way and name the workers in `workflows.predefined_agents`.